A screenwriting app offers an "upgrade this session" button. Some sessions begin on Claude Fable 5.2, others on Claude Sonnet 5.6 or Claude Mythos 5.2. The developer must pick the button's target, Claude Opus 5.5 or Claude Opus 5.6, and doesn't want the earlier reasoning about the plot to be lost.

That reasoning lives in thinking blocks, which the app sends back with the conversation history. Claude Opus 5.6 reads thinking blocks from Claude Sonnet 5.6, Claude Fable 5.2, and Claude Mythos 5.2, while Claude Opus 5.5 can't read them. Claude Opus 5.6 is the right target: a conversation that moves to it from any of those three models, or from Claude Opus 5.5, keeps its reasoning.

The reverse direction differs. Claude Opus 5.6's own thinking blocks don't carry over to other models, and the API drops them from those requests.